**Welcome email to a contractor joining a Claude project on a Mac**

Hi Tomasz,

Before Monday, please get your MacBook able to call the Claude API. We don't hand out keys for local development. Work on your own computer uses CLI sign-in, in which the `ant` command-line tool signs you in and your code then calls Claude as you, inside one workspace of our organization.

There are two quick ways to install `ant` on macOS, and either is fine. With Homebrew:

```bash
brew install anthropics/tap/ant
```

Or with the install script, which is the same command our Linux and WSL (Windows Subsystem for Linux) colleagues run:

```bash
curl -fsSL https://platform.claude.com/install/ant.sh | sh
```

Once it is installed, sign in:

```bash
ant auth login
```

A browser window opens. Because this is your first sign-in, it asks you to make a choice or two. If your account belongs to several organizations, as it may from other client work, pick ours first. Someone with a single organization skips that step. Then select the workspace. The CLI keeps an access token for that workspace on your machine.

You asked whether there is a secret you should put in your password manager. There isn't one. CLI sign-in is one of three methods, along with Workload Identity Federation and App Attest, that give code a short-lived access token valid for a single workspace. None of the three involves creating a key, pasting it anywhere, or rotating it later.

See you Monday,
Adaeze